Part 3 of the Claude Code communications kit, published in the Claude Help Center, is the quick reference for admins who are rolling Claude Code out to an organization. It contains one-line Slack replies to the questions developers ask most, prompt templates for everyday tasks such as fixing a bug or opening a pull request, and a directory of links. Claude Code ships frequently, so an admin should check any version-specific detail against code.claude.com/docs before passing the material around internally.